**Our company pays Anthropic directly for the Claude Platform. I heard we can have the Claude usage inside Railway show up on our Anthropic bill. Is that a real thing?**

It is. Railway supports linked billing, which is in beta. The condition is the one you describe: Anthropic must bill your Claude Platform organization directly. If it does, you can link that organization in Railway, and from then on Anthropic bills you for the Claude usage that happens in Railway. Railway's Claude Marketplace listing notes that some credits can't be used, and any subscription Railway charges is billed separately.